# Troubleshooting: a `pluginConfigs` entry in a repository has no effect in Claude Code

**Symptom.** A team adds `pluginConfigs` to a repository's `.claude/settings.json` or `.claude/settings.local.json` to set a plugin option, such as the Project instructions setting that controls whether Claude Code reads `AGENTS.md` files. Claude Code behaves as if the entry were missing.

**Cause.** `pluginConfigs`, which holds non-sensitive plugin options by plugin ID, has user or managed scope and is unset by default. Claude Code deliberately ignores project and local entries. It substitutes these values into plugin hook, MCP, and LSP configurations, and a cloned repository must not be able to supply them.

**Fix for one person.** Fill in the plugin's `userConfig` configuration dialog. Claude Code then records the non-sensitive answers in your user settings, `~/.claude/settings.json`, with no manual edit.

**Fix for an organization.** Put the entry in managed settings, the settings that the organization deploys.

**If the entry is in the right file, check the plugin ID.** Built-in plugins share the `pluginConfigs` key, and their IDs end in `@builtin`. The Project instructions setting lives at this path:

```
pluginConfigs["cc-plugin-agents-md@builtin"].options.instructionFiles
```

The ID depends on the Claude Code version. Before v2.1.285 the plugin was called `agents-md@builtin`. Later versions accept an entry under either ID, so an existing `agents-md@builtin` entry is still read after an upgrade and is not the cause of the problem on a current version.